The command-development skill is one of seven skills in the plugin-dev toolkit, which lives in the anthropics/claude-plugins-official GitHub repository. It gives guidance on creating Claude Code slash commands. Its topics are the command file format, YAML frontmatter fields, dynamic arguments, file references, bash execution, and command organization and namespacing. It also covers plugin-specific features such as `${CLAUDE_PLUGIN_ROOT}`, integration with plugin agents, skills and hooks, and patterns for validation and error handling.